Agents run arbitrary code, so the Claude Agent SDK hosting cookbook's Kubernetes tier limits agent pods to reaching `api.anthropic.com` and nothing else. Only two outbound paths stay open from a pod: port 443 to a proxy that relays requests to Anthropic's API, and port 53 for DNS. Traffic bound for the internet, for other services or for other namespaces gets dropped at the network level. The two components behind this are the egress proxy and the Kubernetes NetworkPolicy.